**Q: What per-document analysis does the DealCentre AI connector give Claude?**

The Intralinks DealCentre AI MCP (Model Context Protocol) server, which connects Claude to deals on Intralinks' dealmaking platform, can pull AI-generated document insights. Its Claude marketplace listing gives four examples: classification, summaries, keywords and redaction detection. The listing introduces them with "such as," so they are offered as examples and not as a closed list. A reviewer working through an M&A (mergers and acquisitions) data room could ask Claude for a document's summary and keywords, or for its redaction detection result. The server's tool list includes one named `get_document_insights`.